# Stateless by Default: How Far MCP's SEP-2575 Goes

SEP-2575, "Make MCP Stateless", is a proposal for the Model Context Protocol (MCP) that was created on 2025-06-18 and reached Final status. In a stateless protocol, every request can be understood in isolation, without session state that the receiver kept from earlier requests. SEP-2575 describes its result as stateless "by default", and the qualifier is deliberate.

**The remaining exception.** SSE streams, whether the client or the server initiates them, tend to hold multiple requests within the context of one stream, depending on how the word "request" is read. MCP is therefore not fully stateless under this design. Two limits contain the exception: each stream is constrained to a single HTTP request, and using streams is optional. An implementation takes on that complexity only when its situation requires it.

**The reach across transports.** Statelessness applies to the STDIO transport as well as to HTTP. The proposal holds that the transport should be an implementation detail only. When one version of a protocol supports functionality that does not map cleanly onto another version, the two are really different protocols. A uniform model lets developers move a service from one transport to another without significant changes to application behavior, and it makes correct proxying between transports easier. Without it, feature gaps and division between implementations would continue, producing confusion and incompatibility.

**The status of the text.** SEP-2575 is preserved as a historical record of the design as accepted. It explains the reasoning, but the specification changed after finalization, and the authoritative, up-to-date requirements are in the current MCP specification at modelcontextprotocol.io/specification.